A migration eval compares the incumbent, the model now in use, with a successor, and it is the setting where model-generated gold answers do the most harm. Gold derived from the incumbent makes the incumbent look best by construction under reference-match scoring, while the successor is penalised for every stylistic difference. The rule for any such comparison of Claude models is absolute: when the question is A vs B, model A's outputs must never be the gold.